# Worked Example: A Business Card and Flyer for Morning Ritual

Claude Academy's "Create brand assets" use case follows a coffee shop, Morning Ritual, that asks Claude for two matching print pieces.

**The request.** The prompt gives concrete specifications for each asset. The business card is 3.5" × 2" and carries the address 125 Hudson Street, New York, NY 10013 and the site morningritualnyc.com. Its print specs are 32pt cardstock, soft-touch coating, bleeds (artwork that extends past the trim edge) and crop marks (guides showing where to cut). The card also needs a QR code to the website, drawn "with rounded corners instead of blocky squares." The flyer is 18" × 24", meant to be printed professionally for the storefront and edited later if needed. The aesthetic is described as dawn-inspired, with soft watercolor circles, paper grain and a premium, hand-crafted feel.

**The quality check.** The prompt ends by making Claude its own reviewer: "Evaluate and grade your work to make sure all these standards are met. If there is room for improvement in your designs, iterate until you've reached success."

**The result.** Claude delivers three files:

1. `morning_ritual_business_card.pdf`, a print-ready 3.5" × 2" card with 1/8" bleeds, crop marks and the rounded QR code in the layout.
2. `morning_ritual_qr.png`, the same style of QR code as a separate high-resolution image that links to the website.
3. `morning_ritual_poster.pdf`, a print-ready 18" × 24" flyer in CMYK color at 300 DPI.

The pieces use warm browns (#5F4738, #8B7355), cream backgrounds (#F9F7F3), and terracotta and beige accents.